# Reference: The Nine Tools of the Latch MCP

The Latch MCP connects Latch to Claude. It is offered through LatchBio, an entry among the plugins in the Claude marketplace that is summed up with the line "Analyze data and launch bioinformatics workflows." The LatchBio listing says that the connection allows a user to browse data, start bioinformatics workflows and monitor workflow executions, and it names nine tools.

In the order that the listing gives them, the tools are:

1. `list_files`
2. `get_file`
3. `list_workflows`
4. `get_workflow_schema`
5. `launch_workflow`
6. `list_executions`
7. `get_execution`
8. `get_task_logs`
9. `list_workspaces`

The names follow a regular pattern of a verb and then an object, which gives two ways to sort them.

Sorted by verb, four tools begin with `list`: `list_files`, `list_workflows`, `list_executions` and `list_workspaces`. Four begin with `get`: `get_file`, `get_workflow_schema`, `get_execution` and `get_task_logs`. The remaining tool, `launch_workflow`, is the only one that begins with `launch`.

Sorted by object, the nine names fall into these groups:

| Object in the name | Tools |
|---|---|
| Files | `list_files`, `get_file` |
| Workflows | `list_workflows`, `get_workflow_schema`, `launch_workflow` |
| Executions | `list_executions`, `get_execution` |
| Task logs | `get_task_logs` |
| Workspaces | `list_workspaces` |

Workflows account for the largest group, with three of the nine tools. Files and executions each have a pair made of one `list` tool and one `get` tool, while task logs and workspaces each appear in a single tool name.